**Is there something on the Claude marketplace for drawing or making diagrams?**

Yes, tldraw is listed there, at claude.com/marketplace/plugins/tldraw. Its tagline on the Claude marketplace reads "Let Claude sketch, draw, and diagram with you". The listing describes tldraw as a way to draw and diagram while you work, using tldraw and Claude together, and its own wording is "Draw and diagram while you work with tldraw + Claude." The page also carries an "Add to Claude" link, which opens in a new tab.